An IT administrator, Gareth, rolls out Claude Desktop to an engineering department whose sign-in goes through a gateway that Anthropic operates. He wanted the organization's centrally set configuration to reach people coding inside the desktop app, and he had been asking each engineer to copy settings by hand.

Claude Code 2.1.300 (October 14, 2026) changed Claude Desktop's Code tab to apply managed settings, the configuration an organization controls, under specific conditions. The `forceLoginGatewayUrl` setting must name an Anthropic-operated gateway, and that gateway must serve the session's hostname.

There is also a requirement at launch: the gateway must be reachable at start. Gareth confirms that `forceLoginGatewayUrl` points at the Anthropic-operated gateway serving the session's hostname and that engineers' machines can reach it when a session begins.